**Can a 12.x package reach `2026-10-21`?**

*My ticket says to move our C# app to Claude API version `2026-10-21`. We're on major version 12 of the `Anthropic` NuGet package. Will the newest 12.x do, or is a bigger jump required?*

You need the jump to 13.0.0. That release of the Anthropic C# SDK was the first to use API version `2026-10-21`, so nothing in the 12 line gets you there. The reason lies in how the SDK selects a version: every Claude API request uses an API version, and the SDK uses the one that was current when its major version was released. Scope the ticket as a major-version upgrade of the package, and follow Anthropic's guide "Migrating to API version 2026-10-21" for the upgrade steps.